When a workflow fails partway through, or when you stop it yourself, you can pick it up again without repeating the agents that had completed their work. Open `/workflows` and press `p`. This option arrived in Claude Code 2.1.345. For selecting text in fullscreen mode without a drag, that version also lets you click the start of the passage and then Shift-click its end, provided your terminal passes Shift-clicks to Claude Code.